**Where did the idea for Lovable come from?**

Lovable grew out of a weekend side project. In early 2023, Anton Osika, Lovable's CEO and co-founder, built a tool to help developers move faster with AI and posted it to GitHub as an open-source experiment. It went viral, but the people who showed up to use it weren't the developers he had built it for. A few days later he woke up certain about what that meant. "I realized the world is not going into a future where just us engineers look at code to build software," he said in Anthropic's case study. "It's going to be a completely new type of interface." That morning, he and co-founder Fabian Hedin mapped out what became Lovable.